**Zoom RTMS: use the library or hand-roll the sockets?**

Use the library unless you need control over the protocol itself. The zoom-rtms skill in the partner-built Zoom plugin (anthropics/knowledge-work-plugins) describes two ways to implement Zoom Realtime Media Streams (RTMS). The first is the `@zoom/rtms` SDK, which the skill recommends and calls the fastest approach for getting meeting transcripts; its guide is `examples/sdk-quickstart.md`.

The second is a manual WebSocket implementation of the raw protocol. For developers who need full protocol control, the skill labels `examples/manual-websocket.md` as "START HERE". Its comparison says the SDK means less code and automatic reconnection, whereas going manual means more code and handling reconnection yourself.